A Claude Code session routed through an LLM gateway, a Claude apps gateway or a custom `ANTHROPIC_BASE_URL`, or set to use Amazon Bedrock, Claude Platform on AWS, Google Cloud's Agent Platform or Microsoft Foundry, does not send Anthropic the claude.ai Project configured for usage reports. The Project is also withheld if the user didn't sign in with a claude.ai account or if `CLAUDE_CODE_ATTRIBUTION_HEADER` is `0`, and cloud sessions follow a separate rule. These limits govern the `attributionProject` setting, whose Project is sent only when Claude Code uses the Anthropic API provider directly and every other condition holds.